Finishing sign-up is not enough to start sending requests to Claude through AWS. Beyond an active, subscribed AWS account, a developer needs a working AWS CLI installation and the ID of a workspace. The account needs outbound web identity federation switched on, once. The calling IAM principal needs `aws-external-anthropic:CreateInference` on that workspace along with the STS actions `sts:GetWebIdentityToken` and `sts:TagGetWebIdentityToken`, plus `aws-external-anthropic:CallWithBearerToken` when it authenticates with an API key. Together these items form the checklist to complete before making API calls on Claude Platform on AWS.